**Support reply: "Which variables does MCP tunnels `setup init` need from us?"**

> We are provisioning our first MCP tunnel on Claude Platform. Our template sets `ANTHROPIC_SERVICE_ACCOUNT_ID`, both identity token variables, and no API address. Is that enough?

Not quite. Here is what to change for the research preview's setup component.

**Keep the federation settings.** `setup init` authenticates through Workload Identity Federation (WIF). It reads `ANTHROPIC_FEDERATION_RULE_ID` and `ANTHROPIC_ORGANIZATION_ID`. It also reads `ANTHROPIC_WORKSPACE_ID`, which is optional.

**Remove one token variable.** The identity token comes from exactly one of `ANTHROPIC_IDENTITY_TOKEN_FILE` or `ANTHROPIC_IDENTITY_TOKEN`. Choose one and unset the other.

**The service account line is unnecessary.** The setup component derives the service account from the federation rule, so `ANTHROPIC_SERVICE_ACCOUNT_ID` does not need a value of its own.

**Add the API address.** `init` has no built-in Claude API base URL. Set `API_URL` or pass `--api-url`; one of them is required.

A trimmed template, with placeholders:

```bash
API_URL=<claude-api-base-url>
ANTHROPIC_FEDERATION_RULE_ID=<rule-id>
ANTHROPIC_ORGANIZATION_ID=<organization-id>
ANTHROPIC_IDENTITY_TOKEN_FILE=<path-to-token-file>
```

With those inputs in place, a run proceeds in this order. It attaches to a tunnel or creates one, generates a certificate authority (CA) and a server certificate, registers the CA, and retrieves the tunnel token. Everything it produced is then written to the destination named by `--output`, so check that location after the first run.